**Switching an MCP connection to OAuth on your own server**

An MCP server is already connected to an agent on a self-hosted Claude Managed Agents server, its token kept in a vault and its host permitted. Now the team wants to use OAuth credentials for it. Permitting the MCP server's host alone no longer covers the setup, because the token endpoint's host is required too. Add it alongside the first one on the allowlist for MCP servers.